Whether the Anthropic PHP SDK retries a Claude API request, and how long it pauses first, can both be directed by the response. The pause lasts for the time given in `retry-after`, with a short exponential backoff as the alternative. The yes-or-no decision normally depends on the HTTP status, but a `true` or `false` value overrides that status when it arrives in the `x-should-retry` header.